# Timeline: from checkout to demo with a Dockerized OpenShell gateway

This is the order of operations for the openshell-policy quickstart in Anthropic's claude-quickstarts repository when the NVIDIA OpenShell gateway runs in Docker and its tools run in the ops container, reached with `scripts/ops`.

**Stage 1: local preparation.** `make dev` runs on the machine, creating the `.venv` for `make apply` and the gRPC client that the container will share.

**Stage 2: image and gateway.** `make ops-image` builds the ops container. `make pki` and `make gateway-up` follow, both on the machine itself.

**Stage 3: confirmation.** `scripts/ops openshell status` should print "Connected" and "Authenticated (mTLS transport)".

**Stage 4: tests, keys and checks.** These run in the container:

```sh
scripts/ops make test
scripts/ops make keys && scripts/ops make check
```

**Stage 5: back on the machine.** Neither target takes the prefix:

```sh
make apply && make image
```

**Stage 6: OpenShell settings and the enforcement check.**

```sh
scripts/ops make openshell-settings
scripts/ops make enforce-check
```

**Stage 7: services and demo.** The dispatcher starts first, and the remaining three commands each run in their own terminal:

```sh
scripts/ops make dispatcher
OPS_ANT_PROFILE=1 scripts/ops make reviewer
scripts/ops make audit
OPS_ANT_PROFILE=1 scripts/ops make demo
```

The `OPS_ANT_PROFILE=1` prefix mounts the operator's `ant auth login` profile read-only into the container for commands that call the API with the operator's credentials. It must never accompany the dispatcher, whose only API credential is the environment key.